**Admin API additions in Anthropic Java SDK 3.19.0**

Connectors, Connector Requests and Connector Request Blocks were added to the Admin API coverage of the Anthropic Java SDK in version 3.19.0, released on 2026-12-09. That version also added support for two operations on the IP allowlist, reading it and replacing it. A third addition was a set of endpoints for Claude Tag Bundle repositories and plugins.